Deciding who resends a declined Claude API request comes down to two questions. First, does the model have server-side fallback? Claude Haiku 5.5 (`claude-haiku-5-5`), for one, does not. Second, does the application need custom logic for what happens after `stop_reason: "refusal"` arrives? A model lacking server-side fallback, or a need for custom logic, points to the same choice: retrying the refused request on another model in code that you write yourself.